A support team lead has a paragraph that agents paste into a chat assistant dozens of times a day, asking it to summarize a customer ticket. He wants the team's server to supply that wording instead. In the Model Context Protocol (MCP), version 2026-07-28, a server can expose it as a prompt, a template that users select, and an ordinary written instruction belongs in text content.

Text content represents a plain text message. It has a `type` of `text` and a `text` field holding the words:

```json
{
  "type": "text",
  "text": "The text content of the message"
}
```

This object goes in the `content` field of a prompt message, beside a `role` of "user" or "assistant". Among the content types that MCP prompt messages allow, text is the most common one for natural language interactions, and it is all that his summary request needs.